**Reviewing a PR with extra fields on the advisor tool**

*A colleague added `max_uses`, `max_tokens` and `caching` to our advisor entry. Are these real, and are they needed?*

```json
{
  "type": "advisor_20260301",
  "name": "advisor",
  "model": "claude-opus-5-5",
  "max_uses": 2,
  "max_tokens": 1500,
  "caching": {"type": "ephemeral", "ttl": "5m"}
}
```

All three are real, and all three are optional on the Claude API's advisor tool (beta, server-side), which lets the request's executor model consult a more intelligent advisor model. `max_uses` caps the number of consultations in a single request, two in this entry. `max_tokens` bounds the advisor's total output on each call, counting thinking and text together, 1,500 tokens here. `caching` turns on caching of the advisor's own prompt, which stays uncached when the field is left out.